**Our Claude Enterprise org uses zero data retention, and migration entries never get past `skills`. Even people who had no chats are stuck. Is something broken?**

No, that's expected. In an organization where **Skill and plugin security scanning** is locked off for a reason other than HIPAA, such as zero data retention or customer-managed encryption keys, a Claude Desktop migration entry in `history-import-status.json` stays `in_progress` with `skills` as the only step in `pending`. That file is the per-user status file that Claude Desktop 4.16336.0 and later writes while moving work from a cloud provider to Claude Enterprise.

The entry looks this way even when the user's Claude (third-party) folder, the data from the cloud provider app, contains no chats or sessions. Count such an entry as finished in your rollout report.